Does asking for schema-shaped JSON force Claude's thinking into that same shape? It does not. A supported model such as `claude-opus-5-6` may think freely, and tool calls and tool results are not bound by the response schema either. Only the direct output has to follow it, so the final response is the structured part. That is the scope of JSON outputs, set with `output_config.format` on the Claude API.